Launched on December 21, 2026, Claude Sonnet 5.6 is the model that Anthropic built for well-scoped coding, agent, and enterprise workloads. Developers select it with the model ID `claude-sonnet-5-6`. Its launch pricing, stated per MTok (million tokens), was as follows:

- Input: $2 USD per MTok
- Output: $10 USD per MTok

An output token therefore cost five times as much as an input token on Claude Sonnet 5.6.